**`client.organization().workspaces().rate_limits()` (Anthropic Rust SDK)**

This accessor has exactly two methods for the rate limits of a workspace. The first, `list(RateLimitListParams)`, sends `GET /v1/organizations/workspaces/{workspace_id}/rate_limits`, and awaiting it returns `Page<WorkspaceRateLimit>`. The second, `update(RateLimitUpdateParams)`, sends `POST /v1/organizations/workspaces/{workspace_id}/rate_limits/{rate_limit_id}` and returns one `WorkspaceRateLimit`. The update path carries both a workspace ID and a rate limit ID, while the list path carries the workspace ID alone.

```rust
// params: RateLimitListParams; awaiting returns Page<WorkspaceRateLimit>
client.organization().workspaces().rate_limits().list(params).await
```